**Q: If you find a real bug in the original while porting, like toml's control-character handling, why on earth wouldn't you just fix it?**

Because an early fix hides translation mistakes. The run1-toml difference report, from Anthropic's code-migration-kit-with-claude-code, faced this with `_dump_str` in toml 0.10.2, which mishandles control characters. Its ruling for the TypeScript port was to reproduce the bug exactly and not adopt the correction.

The final parity gate compares the port's behavior against the Python original. A "corrected" port would differ in every control-character scenario, turning those scenarios into noise that masks real translation errors. The report did not dismiss the fix: it held that the correction is right on the merits and belongs in a flagged post-parity patch.